**Settings getters on `IZoomVideoSDK`**

`getAudioSettingHelper()`, `getVideoSettingHelper()`, `getShareSettingHelper()`, `getNetworkConnectionHelper()` and `GetAudioDeviceTestHelper()` are the settings getters of `IZoomVideoSDK` in the Zoom Video SDK for Linux. Four of the five start with a lowercase "get". `GetAudioDeviceTestHelper()` is the exception: it begins with a capital G, and it returns an `IZoomVideoSDKTestAudioDeviceHelper*`, the helper for audio device testing.

```cpp
// Settings
virtual IZoomVideoSDKAudioSettingHelper* getAudioSettingHelper() = 0;
virtual IZoomVideoSDKVideoSettingHelper* getVideoSettingHelper() = 0;
virtual IZoomVideoSDKShareSettingHelper* getShareSettingHelper() = 0;
virtual IZoomVideoSDKTestAudioDeviceHelper* GetAudioDeviceTestHelper() = 0;
virtual IZoomVideoSDKNetworkConnectionHelper* getNetworkConnectionHelper() = 0;
```